Minutes before a demo, a startup founder opens her new app inside Zoom and sees an empty panel. No message tells her what went wrong.

The zoom-apps-sdk skill in the partner-built Zoom plugin (in Anthropic's knowledge-work-plugins repository) describes this symptom. A Zoom App, meaning a web app that runs inside the Zoom client, will not load unless its domain is whitelisted. Without that, the client shows a blank panel with no error message.

To whitelist the domain, she goes to Zoom Marketplace at https://marketplace.zoom.us/, opens her app and selects the Feature tab. Under Zoom App she finds Add Allow List and enters the domain. For production that is her real domain, such as `yourdomain.com`. For development it is the ngrok tunnel domain, such as `xxxxx.ngrok.io`.